Staging a script with `git add fetch.py`, or naming it in a commit message or pull request body, is not refused for what the script holds. Claude Code's privacy mod, which guards the user's email address, allows this by removing git and gh commands before looking for script names, cutting from the first word (past any `VAR=value` assignments) to the next newline, `;`, `|` or `&`, quotes and heredoc kept whole. Spellings like `git.exe`, `"git"`, `(git`, `env X=1 git` or `NAME="Jo Smith" git add` get no such removal, nor does a non-git heredoc like `bash <<EOF`.